Escape-room designers brainstorm puzzles in an editor where suggestions from Claude Fable 5.1 appear word by word. Sometimes another model finishes a suggestion, and the designers want the editor to show it.

That handover comes from server-side fallback, the beta in which the API retries a request on another model after a safety classifier refuses it. It runs on the Claude API and Claude Models on Google Cloud (Anthropic managed). The streamed request includes the beta `server-side-fallback-2026-07-01` and this field:

```json
"fallbacks": "default"
```

From the stream, the editor can do three things. It can show text as it arrives, it can mark the point where another model takes over, and it can find the model that answered. The editor should take that last value from the response and not hard-code it, since Anthropic sets the `"default"` routing for each model and can change it.